A defendant who wrongfully exercises dominion over property in a way inconsistent with the plaintiff's rights satisfies the middle element of a three-part baseline in Anthropic's litigation-legal plugin. The plaintiff must also have owned the property, or held a right to possess it, when the act occurred, and must show damages. Taken from Restatement (Second) of Torts § 222A and offered as a starting list rather than controlling law, these elements form the claim-chart skill's template for conversion.